**Q: What are the `<system-note>` and `<session-context>` tags in my transcripts?**

I'm new to the Compliance API. The first user message of a remote session is nothing but a tagged block.

**A:** In Claude Tag and the new projects experience, some text that Anthropic's servers add for Claude sits between XML-style tags inside a `text` block of a `user` message.

* `<system-note>` holds a note for Claude, such as how to handle the message or what changed in the session.
* `<session-context nonce="...">` holds instructions and context for the session, such as a project's instructions and memory. Its closing tag repeats the `nonce` attribute.

The session context usually opens the first `user` message and can be the whole message, which fits what you saw. A person can also type these tags, so they don't prove authorship.